For years a company has mostly been the acquirer, but now it is selling a division. Its M&A counsel wonders whether the assistant she configured around past purchases will treat her as the buyer regardless.

The corporate-legal plugin from Anthropic's claude-for-legal repository addresses this in its cold-start-interview skill, which lists "Don't hard-code buy-side" among its failure modes. The skill tells Claude that the practice profile, the config file holding the team's standing approach, captures the house tendency and is to be written side-agnostic. The actual posture is set deal by deal. For the sale, she runs:

```
/corporate-legal:cold-start-interview --new-deal
```

That interview asks which side applies to this deal, buy-side or sell-side, and the answer may differ from the house default. She answers sell-side, and it goes into the deal's `deal-context.md` file.